**ask-analyst and ask-analyst-git in the Diversion plugin: a comparison**

The Diversion plugin in the Claude marketplace connects Claude Code conversations with commits so that people can find out why a change was made. It covers two places where commits live, Diversion itself and Git repositories synced to it, and it requires dv. Two of its included components have similar names and divide along the same line.

| | ask-analyst | ask-analyst-git |
|---|---|---|
| Commits it concerns | Diversion commits | Commits in a `.git/` repository continuously synced to Diversion |
| What the request needs | Reading the AI conversations captured for those commits | Reading the AI conversations captured for those commits |
| Relationship | The component for Diversion commits | The Git-workspace counterpart of ask-analyst |

ask-analyst has a second stated use. It is also meant for general questions about repository files that benefit from blame plus linked-trajectory analysis. Blame, in version control, means tracing the lines of a file to the commits that changed them.

The condition attached to ask-analyst-git is specific: it is described for a `.git/` repository that is continuously synced to Diversion.

Alongside these two components, the plugin offers a slash command, `/ask`, for investigating the AI conversations behind commits, files or features. When it runs, a sub-agent blames files, walks the commit log, and fetches the linked Claude Code transcripts for whatever commits it discovers.